An infrastructure engineer at a furniture manufacturer hosts all monitoring tools on the internal network. She pointed the Claude add-in for Excel at a receiver whose host resolves to a `10.x` address. Accountants use Claude all day without seeing an error, yet her dashboards stay empty.

The likely cause is the location of her custom OpenTelemetry collector for Claude for M365, the Claude add-ins for Excel, PowerPoint, Word, and Outlook. The add-in is served from the public internet and exports from each user's browser. Browsers can refuse its requests to a host in a private IP range, such as `10.0.0.0/8`. A collector there may receive nothing, and the task pane, the add-in's panel in Office, shows no message about it.

She should check in the browser's developer tools whether exports arrive. This applies to Claude Enterprise organizations and direct-provider deployments alike.